**When one-shot and multi-shot prompting pay off**

One-shot and multi-shot prompting, the technique of including sample input/output pairs in a prompt for Claude, are especially useful in two circumstances. The first is when you need outputs that are consistent and well formatted. The second is when you want tricky edge cases, such as sarcasm in sentiment analysis, handled reliably.